**Routing workflow example: "Python functions"**

A routing workflow for video scripts can be traced with the topic "Python functions". In this illustration, the application sends Claude a user message asking it to categorize the video topic, and the assistant message in reply is "Educational". The server then makes a second call, sending Claude the specialized prompt for the Educational category with Python functions as the topic. The response to that second call is the script.